The `international-expansion` skill in Anthropic's employment-legal plugin (claude-for-legal repository) holds no country-specific employment law. The skill gives its reason: the substantive rules change frequently and vary by role, headcount and industry. In place of a stored reference table, it routes every country through a briefing to outside counsel.